**Q: We're adding a webhook handler to our self-hosted agent setup. How does it check incoming payloads? Also, is the base URL variable mandatory?**

For self-hosted Claude Managed Agents (beta), set `ANTHROPIC_WEBHOOK_SIGNING_KEY` on the host that runs the webhook handler. That key verifies incoming webhook payloads, and you are the one who sets it.

`ANTHROPIC_BASE_URL` is optional and serves an unrelated purpose. You set it on the worker host, the machine that serves the environment's queue, when you want to override the default API endpoint. Leave it unset and the default endpoint is used.

```bash
# Webhook handler host
export ANTHROPIC_WEBHOOK_SIGNING_KEY="<signing key>"

# Worker host, optional
export ANTHROPIC_BASE_URL="<endpoint>"
```